Dmitri, a QA tester, gets a report that a panel running inside Zoom looks right on a Windows laptop but renders differently on a Mac. Before he writes a test plan, he wants to know whether both machines draw the page with the same software.

They don't. According to the Zoom Apps architecture reference in the partner-built Zoom plugin, in Anthropic's knowledge-work-plugins repository, Zoom's embedded browser uses a different engine per platform. Windows uses WebView2, which is Chromium, modern, and has good DevTools. macOS uses WKWebView, which is WebKit and behaves like Safari. iOS uses WKWebView and Android uses WebView, both with a mobile viewport. Some surfaces use CEF (Chromium Embedded), and camera mode is one of them. Dmitri's plan can list each platform separately, with camera mode as its own case if the app uses it.